`user.define_outcome` is the default kickoff event for a Claude Managed Agents session whose job is one checkable deliverable, such as an artifact, a report or a PR. It takes the place of `user.message`. The event carries a rubric, meaning your criteria for the result. The harness grades each iteration against that rubric, and the agent revises its work until it passes. In Python, the event is sent with `client.beta.sessions.events.send`.